**Two events finish a custom tool call that needed permission**

Custom tools run in your own system, so a permitted call isn't resolved until you supply its output. In Claude Managed Agents (beta), a custom call that needs approval shows `ask` in `evaluated_permission`. You approve it with the same confirmation event that other tool calls take, `user.tool_confirmation`. Next, run the tool and send the output back, shown here in Python with `output` holding the tool's text:

```python
{
    "type": "user.custom_tool_result",
    "custom_tool_use_id": event.id,
    "content": [{"type": "text", "text": output}],
}
```

That second event is `user.custom_tool_result`.